`environment_variable` is the `auth.type` of a Claude Managed Agents vault credential that supplies a secret, such as an API key, to code running in a session's sandbox. The credential has a top-level `display_name` and an `auth` object holding `secret_name`, `secret_value`, `networking` and the optional `injection_location`. This credential type is not supported with self-hosted sandboxes.

```json
{
  "display_name": "Notion API key for sandbox",
  "auth": {
    "type": "environment_variable",
    "secret_name": "NOTION_API_KEY",
    "secret_value": "ntn_your-secret-here",
    "networking": {
      "type": "limited",
      "allowed_hosts": ["api.notion.com"]
    },
    "injection_location": { "header": true, "body": false }
  }
}
```